Safety screening metadata sits outside your customer-managed encryption key (CMEK). Anthropic retains it under Anthropic-managed encryption, and it stays readable after you revoke your key. The term covers records that come from Anthropic's automated safety scans, with pattern identifiers and match indicators as examples. Conversation content is not part of it.